The Claude Science desktop app executes analysis code in a local sandbox on the member's own computer. Whether endpoint detection and response (EDR) software sees that activity in the usual way depends on the operating system. macOS runs the processes as ordinary children of the app, Windows runs them in an AppContainer, and Linux places them in a separate PID namespace. This describes the old standalone app, whose access ended on December 16, 2026 (January 8, 2027 for Enterprise); Claude Science is now in Claude.